**One deck workflow for PowerPoint and chat**

How slides get produced depends on where Claude is running. A chat session calls for creating a `.pptx` file or adding to one the user has uploaded, while the PowerPoint add-in has a live, open deck that receives the slides directly. Because only these mechanics change and the workflow remains identical, identifying the environment is set as a step to take before the work begins. This check opens the `competitive-analysis` skill, Anthropic's competitive landscape deck framework in the anthropics/financial-services repository.